What a group is called, what it is for, which roles it holds, how it came to exist and when it was made or changed all arrive together in one JSON object from the Claude API. Those details sit in `name`, `description`, `roles`, `source_type`, `created_at` and `updated_at`, alongside the identifier in `id`. These seven fields form the body of a successful (status 200) reply from Get Compliance Group, `GET /v1/compliance/groups/{group_id}`.